**How to catch up on changes to Anthropic's Privacy Policy**

Anthropic regularly reviews and updates its Privacy Policy. Someone who last read it a while ago can find what changed in a few steps.

1. **Open the running summary.** The Anthropic Privacy Center article "Updates to our Privacy Policy" summarizes the changes under their effective dates, with the newest first.

2. **Find the entries after your last reading.** Work upward from that point to the top of the article.

3. **Note what each entry changed.** Some entries are short. The one effective February 19, 2025 reported minor updates clarifying how users can use Anthropic's services, including optional features like integrating with other applications and sharing content with others. The one effective May 1, 2025 reported that a reference to the Development Partner Program had been added in Section 10 (Legal Bases of Processing).

4. **Check whether a change applies to you.** Certain additions concern only some users. Effective January 12, 2026, the policy gained a link to a new Consumer Health Data Privacy Policy. That policy applies to users in US states with consumer health data laws who choose to integrate third-party health applications with Claude.

5. **Watch for material that moved.** The January 12, 2026 update also gathered Anthropic's regional supplemental disclosures under Section 11. Anthropic described both January changes as minor.

6. **Compare the wording if the summary isn't enough.** At the top of the Privacy Policy page, the Previous Version link opens the previous version, which you can read against the current text.